**Q: We finished setting up Workload Identity Federation last week and nothing broke, not even a warning. That means our CI jobs are keyless now, right?**

Not necessarily. Working calls don't show which credential authenticated them. Workload Identity Federation replaces a static key with short-lived tokens from your identity provider, but the Anthropic SDK ranks `ANTHROPIC_API_KEY` above the federation tiers when it resolves credentials. A forgotten key in the environment overrides federation silently, and your jobs keep calling the Claude API with that key.

Look for the variable in every place where the workload runs: the container environment, CI secrets and shell profiles. It has to be unset in all of them. Then run the CLI command `ant auth status` inside the job to see which credential source won.